ZDR, short for zero data retention, is not available for Claude Managed Agents (beta), with a single exception: self-hosted Managed Agents under Legacy ZDR. A Managed Agents session is a stateful resource, so its transcript remains in place until you delete it. This eligibility status also applies when you use Managed Agents features such as permission policies.